**Two Developers, Two Platforms: A Worked Example with swift-lsp**

Suppose that Priya works on a Mac and Tomás works on a Linux machine, and both edit the same Swift project in Claude Code. They want code intelligence for it, so they turn to swift-lsp, a plugin found under `/plugins` in Anthropic's `anthropics/claude-plugins-official` repository. The plugin brings SourceKit-LSP, the language server for Swift, to Claude Code.

Their first question is whether the plugin fits their files. The project's code is stored in files ending in `.swift`, and that is the extension swift-lsp supports.

Next, each of them needs SourceKit-LSP on their own machine, and here their paths differ.

Priya has a choice on macOS. She could open the App Store and install Xcode, or she could install Swift from a terminal. She picks the terminal:

```bash
brew install swift
```

Had she installed Xcode instead, that would also have met the plugin's macOS instructions.

Tomás follows the Linux instructions, which name a single route. He goes to swift.org, opens https://www.swift.org/download/, then downloads Swift and installs it.

| Developer | Platform | Documented way to get SourceKit-LSP |
|---|---|---|
| Priya | macOS | Xcode from the App Store, or `brew install swift` |
| Tomás | Linux | Swift downloaded from swift.org |

Both developers have now completed the installation that swift-lsp describes for their platform.